Why does a Messages API request need a particular tool when the goal is only to use a Skill, such as the pre-built Excel (xlsx) one? The answer lies in where the work happens. On the Messages API, Claude's Agent Skills run inside a container, and that container belongs to a tool that the request must therefore include next to `container.skills`. That tool is the code execution tool.